**Assembling the parameters for a session that works on an uploaded CSV**

Three IDs feed a Claude Managed Agents session with a mounted file: the stored ID of an existing agent, the environment's ID and the upload's ID. Agents are persistent, so the request path reuses the agent ID and does not create an agent. Async tools come on when `OfEnabled` holds an empty struct. In Go, all of this fills the beta type `anthropic.BetaSessionNewParams`, which goes to `client.Beta.Sessions.New`.

```go
params := anthropic.BetaSessionNewParams{
    Agent:         anthropic.BetaSessionNewParamsAgentUnion{OfString: anthropic.String(agent.ID)},
    EnvironmentID: environment.ID,
    Resources: []anthropic.BetaSessionNewParamsResourceUnion{{
        OfFile: &anthropic.BetaManagedAgentsFileResourceParams{
            FileID:    file.ID,
            MountPath: anthropic.String("/data.csv"),
        },
    }},
    AsyncTools: anthropic.BetaManagedAgentsSessionAsyncToolsParamsUnion{
        OfEnabled: &anthropic.BetaManagedAgentsSessionAsyncToolsEnabledParams{},
    },
}
session, err := client.Beta.Sessions.New(ctx, params)
```